**No `product` field on my connector usage rows. Why?**

You only get it by asking for it. On the Claude API's Get Connector Usage endpoint (`GET /v1/organizations/analytics/connectors`), `product` appears on a row only when the request grouped by that dimension, so add `group_by[]=product` to the query.

Once grouped, the field names the product that produced the row's activity. There are five possible values, which are the canonical Cost & Usage product names:

- `chat`
- `claude_code`
- `cowork`
- `office_agent`
- `chat_cowork_unified`, for Chat and Cowork unified (Cowork's features inside claude.ai chat)

The endpoint is for organizations on a Claude Enterprise plan, and the API key must carry the `read:analytics` scope.